The Reports V2 (CX Analytics) group of Zoom Contact Center endpoints includes three whose OAuth scopes do not use a `dataset_` resource name. As given in the granular scopes reference of the partner-built Zoom plugin for Claude, List operation logs maps to `contact_center:read:operation_logs:admin`. List historical Zoom Phone to Contact Center call journey data maps to `contact_center:read:call_journey_log:admin`. List historical engagement log data maps to `contact_center:read:engagement_log:admin`.